**Scoped allow rules such as `Bash(npm test *)`**

`Bash(npm test *)` is a scoped allow rule in the Claude Agent SDK: a tool name with a pattern in parentheses. It auto-approves only the `Bash` calls that match the pattern. Other `Bash` calls that need approval aren't covered by the rule, and they fall through to the permission mode. The rule goes in `allowed_tools` in Python or `allowedTools` in TypeScript:

```typescript
const options = {
  allowedTools: ["Bash(npm test *)"]
};
```